**Q: If Transcripts land in my customer's own bucket, won't they be able to read our system prompt and tool setup?**

On Claude Platform, those parts are omitted. When a customer holds their own bucket under Enterprise Frontier Safeguards (EFS), their Transcripts leave out four things that belong to your company:

- Your system prompt
- Your tool definitions
- Your MCP server definitions
- Your output schemas

The Transcripts in question go to the bucket set as the linked workspace's transcripts storage, `transcripts_storage` in the Admin API, on either Amazon S3 or Google Cloud Storage. Tell your customer about these omissions during setup so they know what to expect from the files. This statement covers Claude Platform specifically.